# What leaves your network with a self-hosted Agent Proxy

The self-hosted Agent Proxy for Claude Code is a proxy that you run inside your own network, with your sessions' requests passing through it. Hosting it yourself doesn't keep all session data local. Three kinds of data from those requests reach Anthropic, among others.

**API calls.** These cover model calls, claude.ai connector calls, token redemption, and the session's transcript, which records what Claude reads and writes.

**Checks.** A check is a description of a request. The proxy sends the check to Anthropic first and forwards the request afterward. Checks aren't always one per request: a single check can cover a session's connections to the Anthropic API.

A check reports details such as the method, host, and path. By default it goes further and includes the query string and header values. Cookies are among those values, and so are API keys placed in any header other than `Authorization`. The value of `Authorization` is omitted. Today, neither the request body nor the response body is part of a check.

**Relayed GitHub traffic.** This kind applies only to sessions that use Anthropic-managed git. The proxy sends GitHub requests to Anthropic, and from there they continue to GitHub. Unlike a check, a relayed request isn't a description. It travels whole, with headers, cookies, query string, and body, minus the headers that the proxy removes. GitHub's response passes through Anthropic's hands as well.

The three kinds differ most in how they treat content. Checks currently leave bodies out, relayed GitHub requests include them, and the transcript holds what Claude read or wrote during the session.